**I sent a public link to one of my Claude chats to my sister. Only she can open it, right, since I only sent it to her?**

No. A public link to a Claude chat isn't tied to the person you sent it to. Whoever has the link can view the chat snapshot, so if your sister forwards it, the next person can open it as well.

If you want access limited to certain people, Claude has a separate option for that: sharing a chat with specific people, whom you invite by email. Pick that route when the snapshot is meant for particular readers, and use a public link when you're fine with anyone who holds it seeing the conversation.